Only 20 lines ever appear in the Claude usage table of a Ruby on Rails app for dental-supply orders, though the company has far more API keys than that. The code makes one raw HTTP call and renders the response.

Twenty rows is the default page size of Claude Platform's beta Usage and Cost Analytics API, and the remaining rows are on later pages. With curl or other raw HTTP, the caller repeats the request with identical parameters plus `page=<next_page>`, continuing while `has_more` is true.

The SDKs and the `ant` CLI fetch the further pages for you. In the Ruby SDK this happens through `auto_paging_each`, and in the PHP SDK through `pagingEachItem()`. Moving the Rails code to the Ruby SDK removes the need for a manual loop. Either way, an HTTP 410 means the cursor expired and paging must restart from the first page.